A reporter sorting AI startups into categories is about to file one under tools that write code. Her editor asks whether the company's own chief executive would accept that label.

For Lovable, whose product turns plain-language descriptions into software, the answer is no. In Anthropic's case study on the company, CEO and co-founder Anton Osika said: "We're not in the business of code generation." He gave a different description: "We're in the business of unlocking new economies and empowering every human out there who wants to create something." He also summarized the method: "We take something that's super complex, and we try to make it seem very, very simple."

The reporter may still choose her own category, but she can quote these lines as Osika's account of what Lovable does.